**Fixing `Could not load AWS credentials` or `Could not load Google Cloud credentials`**

For Claude Code's `Could not load AWS credentials` and `Could not load Google Cloud credentials` errors, run your provider's sign-in command and then retry:

```bash
# AWS
aws sso login --profile myprofile

# Google Cloud
gcloud auth application-default login
```

Check the detail after the `·` as well. If it reads `AWS default-chain credential resolve timed out`, the credential chain hung rather than failed. Follow the timeout steps instead, which begin with running `aws sts get-caller-identity` in the same shell with the same `AWS_PROFILE`.